**I thought all spend limits on Claude reset once a month. Is that still so?**

Monthly is just one of three options. Each spend limit returned by the Claude API's beta endpoint `GET /v1/organizations/spend_limits` has a `period` field whose value is `daily`, `weekly` or `monthly`. The period is the length of the window over which that limit resets, and `amount` caps spend within each such window.

Read the two fields together:

```json
{
  "amount": "50000",
  "currency": "USD",
  "period": "daily"
}
```

Since USD amounts are in cents, this limit allows $500.00 per day. The same `amount` with `"period": "weekly"` would cap spend at $500.00 per week. The endpoint requires the header `anthropic-beta: spend-limit-reads-2026-09-26`.